`kubectl delete job,sa,role,rolebinding,netpol` removes a failed setup Job and its objects after a Helm install of a Claude Enterprise MCP tunnel has been removed. Run it if the Job or its pods remain. The field selector matches objects whose name is `mcp-tunnel-setup`:

```bash
kubectl delete job,sa,role,rolebinding,netpol -n mcp-tunnel \
  --field-selector metadata.name=mcp-tunnel-setup
```

Use the departing install's own cluster context.